**`claude --resume` and `/resume` on a running background session**

`claude --resume` and `/resume` in Claude Code open the running session itself when the conversation being resumed belongs to a background session that is still running. The exception is a command line that includes `--bg`, which turns the resume into a background dispatch. Versions before v2.1.285 behaved differently: Claude Code refused, and told you to open the session with `claude attach <id>` or to stop it first with `claude stop <id>`.

```bash
claude --resume <session>
```